**Q: MCP elicitation enums are all `type: "string"`, right? Even when the user can pick more than one option?**

No, the `type` depends on how many values the user picks. In the Model Context Protocol (MCP) schema, version 2026-07-28, elicitation form fields (the fields of an `elicitation/create` form shown in the client) split like this:

- The single-select schemas, `TitledSingleSelectEnumSchema` and `UntitledSingleSelectEnumSchema`, use `type: "string"`, and their optional `default` is a string.
- The multi-select schemas, `TitledMultiSelectEnumSchema` and `UntitledMultiSelectEnumSchema`, use `type: "array"`, and their optional `default` is an array of strings.

A pick-one color field could therefore carry `"default": "Red"`, while a pick-several field would carry `"default": ["Red", "Green"]`. All four schemas let you omit `default`.